People who want to learn Claude and AI in one place on the web can go to academy.claude.com, where courses, tutorials and completion badges are gathered together. The site at that address is called Claude Academy. An entry in the Claude changelog on claude.com announced that Claude Academy had reached general availability.